# How to Get Claude's Reasoning and a Runnable SQL Query from One Response

When Claude explains how it built a query, that explanation must be kept apart from the SQL that goes to the database. These steps follow the Python notebook in the Claude Cookbook guide "Text to SQL with Claude" (September 23, 2024), which sets `MODEL_NAME = "claude-sonnet-5-5"`.

1. **Demonstrate the format with few-shot examples**, meaning solved cases placed in the prompt. Wrap each one in `<example>` tags. Inside, put the question in `<query>`, numbered reasoning in `<thought_process>`, and the answer in `<sql>`. For "List all employees in the HR department.", the guide's four steps name the tables to join, the keys to match, the HR filter, and the names to return.

2. **Send the prompt.** The notebook's `generate_sql(prompt)` helper returns Claude's raw response, stored here as `result`.

3. **Cut the response at the tags.**

```python
thought_process = result.split("<thought_process>")[1].split("</thought_process>")[0].strip()
sql = result.split("<sql>")[1].split("</sql>")[0].strip()
```

Each line takes the text after an opening tag, stops at the closing tag, and trims whitespace.

4. **Execute the extracted SQL alone**, using the notebook's `run_sql` helper:

```python
query_result = run_sql(sql)
```

5. **Compare the reasoning with the query.** The guide asked, "What are the names and hire dates of employees in the Engineering department, ordered by their salary?" Claude's recorded steps covered the join, the key match, the department filter, the selected columns and the sort, and each appeared in its SQL:

```sql
SELECT e.name, e.hire_date FROM employees e JOIN departments d ON e.department_id = d.id WHERE d.name = 'Engineering' ORDER BY e.salary;
```